A museum's technology coordinator wants one tool that can add new wallpaper pictures for the meeting rooms and another that can only replace or remove them. He asks whether Zoom's permissions split that finely. For the Zoom Rooms background image library they do, according to the granular OAuth scopes reference in the Zoom plugin for Claude (anthropics/knowledge-work-plugins).

That library's endpoints use four separate actions, the second part of a scope string, and the same four apply to both content and folders: `read` to get or list, `write` to add, `update` to update and `delete` to delete. For content the full set is:

```
zoom_rooms:read:background_library_content:admin
zoom_rooms:write:background_library_content:admin
zoom_rooms:update:background_library_content:admin
zoom_rooms:delete:background_library_content:admin
```

Folder scopes swap in the resource `background_library_folder`. His adding tool needs the `write` scope, and the other tool needs `update` and `delete`.